Two people at a long-standing client have new roles this quarter. One moved up a level in the same company, and the other now holds a title that comes with the authority to decide. Their account manager asks whether he should treat either of them differently. The Common Room plugin's Contact Signals Interpretation Guide, in Anthropic's knowledge-work-plugins repository, lists both events as job/professional signals and gives each its own reading.

A promotion at the same company signals growing influence, which makes the relationship more valuable. A title change to a decision-maker role comes with a direct instruction: "Upgrade the relationship strategy." For the promoted contact, the account manager recognizes that the existing relationship is now worth more. For the new decision-maker, he revisits and upgrades his plan for how he works with that person.